**What an MCP client learns after registering a webhook**

After registering a webhook under the Model Context Protocol Events extension (SEP-3415, Final, created 2026-10-05), a client can tell whether delivery began later than the position it asked for: `truncated` is true in that case. It also gets a position it can safely store (`cursor`), the expiry that the server has authoritatively granted (`refreshBefore`), a server-derived subscription `id`, and `resultType: "complete"`. Together these make up the response to `events/subscribe`.

```json
{"resultType":"complete","id":"sub_a3f1c8e2b0d49f7e","refreshBefore":"2026-02-19T16:30:00Z","cursor":"cursor_start_001","truncated":false}
```